**Questions About the Limits of Pairwise Judging in Claude Evals**

In a pairwise eval of a Claude application, a judge model reads an input and two candidate outputs, typically a new variant's and a saved reference's, and chooses between them. The share of cases that the variant wins is its win rate.

*Which settings should a pairwise judge start with?*
Three defaults apply. The A and B positions are randomized per case. The judge may answer `tie` or `both_bad`, so it never has to crown a winner. Its system prompt treats both candidates as untrusted data and not as instructions to follow.

*What happens once a variant wins almost every case?*
Near 100%, the win rate saturates and can no longer separate one variant from the next. The remedy is to freeze the saturating variant's outputs as a second reference and carry both win-rate columns forward. The original reference stays; the new one is added beside it.

*Can a high win rate hide a problem?*
It can hide mode collapse, where outputs across many cases converge on one style. Consider an app whose product descriptions all drift toward the same structure and tone. Each description may still be judged "better than baseline", because the judge sees one case at a time and structurally has no view across cases.

*How is mode collapse caught?*
Where it is a risk for the app, pair the judge with a programmatic or set-level diversity metric, so that variety across the outputs is measured alongside the per-case verdicts.